`model`, `max_tokens` and `tools` stay the same across both requests of Anthropic's cURL tool-use example for the Claude Messages API. The request that delivers the tool result repeats this part exactly as the first request sent it, with the tool definition complete:

```json
"model": "claude-opus-5-6",
"max_tokens": 16000,
"tools": [{
  "name": "get_weather",
  "description": "Get current weather for a location",
  "input_schema": {
    "type": "object",
    "properties": {
      "location": {"type": "string", "description": "City name"}
    },
    "required": ["location"]
  }
}]
```

`messages` alone differs, gaining the assistant turn and the tool-result turn.